`load_skill` is the tool that Anthropic's single-agent-loop-kit adds when a harness has no way to load skills on demand. Each skill's name and description are listed in the system prompt, and the agent calls `load_skill` to get the skill body back. The kit's file `templates/skill_loader.py` shows this pattern in about forty lines.